Mechanics at an elevator maintenance firm still can't ask Claude for fault-code histories, although the developer finished the network work yesterday. The remaining piece is in claude.ai and belongs to an Owner or Primary Owner.

A server routed through a Claude Enterprise MCP (Model Context Protocol) tunnel needs a custom connector. Send the Owner the connector URL, the authentication settings to choose, and any OAuth client ID. The Owner then:

1. Opens **Organization settings > Connectors**, clicks **Add** or **Add connector**, and selects the custom connector option, choosing **Web** if asked for a type.
2. Enters the URL, checks or enters the name, and chooses the authentication settings.
3. Leaves **Tunnel OAuth configuration** off and clicks **Add**.

Confirm the route with a tool call through the tunnel. Different steps can apply when the OAuth authorization server is inside your network or its source-IP allowlist blocks Anthropic.